**Q: In a design review, I wrote that the Claude API rate-limits with a fixed-window counter. A reviewer flagged it. What's the correct mechanism?**

Your reviewer has a point: the Claude API uses a token bucket algorithm for rate limiting. Replace "fixed-window counter" with "token bucket" in the design.

The limits themselves are expressed per minute, as a maximum number of requests per minute (RPM) and tokens per minute (TPM), and the maximums come from your organization's usage tier. The token bucket is the algorithm used to apply that rate limiting. For the details of the algorithm and the tiers, read the Rate limits page at https://platform.claude.com/docs/en/api/rate-limits. For your organization's actual numbers, open https://platform.claude.com/spending/rate-limits in the Claude Console.